To validate pull requests against a Claude plugin marketplace, a GitHub workflow needs `contents: read` permission, a checkout through `actions/checkout@v4` with `fetch-depth: 0`, and one further step. That step passes the path of the marketplace file, `.claude-plugin/marketplace.json`, which is also the default of `marketplace-path`. The reference must always name a commit SHA; `@main` is not to be used. The step calls `validate-plugins` from anthropics/claude-plugins-community:

```yaml
      - uses: anthropics/claude-plugins-community/.github/actions/validate-plugins@<PINNED-SHA>
        with:
          marketplace-path: .claude-plugin/marketplace.json
```